Getting a second mount attempt for a Claude Managed Agents (beta) session takes a host fix followed by one event. The need arises when a self-hosted worker could not mount a memory store and failed the work item, leaving the session `idle` with stop reason `requires_action` and no error event soon after the claim. Once the host problem is resolved, requeue the session's work so the next claiming worker retries the mount. The event that does so is `user.interrupt`.